**Routing each kind of refusal in a Claude API application**

To route refusals by kind, an application built on the Claude API has to be able to tell one refusal from another. Anthropic says that a refusal response supplies that information: when Claude declines a request, the response returns a category together with an explanation, both in its `stop_details` field, so the app can route each kind. The announcement appears in the Claude changelog as a Safeguards entry for API accounts, under the title "Refusal responses now say why".